# Repeated token usage across a request's spans

Token usage is not confined to one span per request in Claude API OpenTelemetry traces. A request produces several spans, each one a step in the trace, and its usage is recorded on more than one of them. Adding up usage over every span therefore counts the same tokens multiple times. Any query that tracks token spend has to count each token once.